`*http.Response` is the type that `client.Files.Download` returns in the Anthropic Go SDK, so a file generated by Claude's code execution is read from `file.Body`. Saving it means creating a local file, copying the body in, and closing both. Errors are checked on the download, create, copy and `out.Close()` calls.

```go
file, err := client.Files.Download(ctx, id, anthropic.FileDownloadParams{})
if err != nil {
    log.Fatal(err)
}
out, err := os.Create(id)
if err != nil {
    log.Fatal(err)
}
if _, err := io.Copy(out, file.Body); err != nil {
    log.Fatal(err)
}
file.Body.Close()
if err := out.Close(); err != nil {
    log.Fatal(err)
}
```